**Q: How is Claude supposed to decide whether a math problem gets one scaffold or two under the k12-lesson-differentiation skill?**

The math reference for Anthropic's k12-lesson-differentiation skill sets an order of decisions. Claude is told to pick a primary scaffold first. A second is added only if it contributes a genuinely different mode of support. The test in the reference's words is: "If the second does the same cognitive work as the primary, drop it." This guidance accompanies the scaffold density cap in rule R4, which limits embedded scaffolds (organizers, sentence supports or hint text printed on the problem) to 1–2 per problem. The second slot is conditional, so a problem keeps a single scaffold when the extra one would duplicate it.